Priya has just joined a small company that builds software for clinics. Her first ticket asks her to send several records to a health data server in one request, and she wants guidance she can use while working with Claude.

Anthropic's Claude for Healthcare plugin, in the GitHub repository anthropics/healthcare, includes a skill for this work. The `fhir-developer` skill covers FHIR API development: R4 resources, SMART authorization and endpoint patterns. Its reference file `references/bundles.md` explains FHIR Bundle operations and contrasts batch bundles with transaction bundles, which is the choice Priya faces. She installs the plugin with two commands:

```
/plugin marketplace add anthropics/healthcare
/plugin install healthcare@healthcare
```

The plugin is experimental, provided as-is for evaluation against test or sandbox systems, and not validated for clinical use.